**Design note: running session stores with many workers**

Scope: a service built on the Claude Agent SDK for Python that runs many agent sessions concurrently and mirrors transcripts through one of the SDK's reference `SessionStore` adapters. Each adapter relies on an assumption that the deployment has to uphold.

**S3 assumes trustworthy clocks.** The S3 adapter stores a transcript as part files and orders them by the wall clock of the client that wrote them. Skew of more than 1 second between writer instances may make `load()`, the method that reads a transcript back, return entries out of order. Two remedies exist: run NTP on the writers, or route each session to a single writer.

**Redis assumes clean key components.** The Redis adapter joins `project_key` and `session_id` into keys with `:` as the separator. Values from the SDK, meaning `project_key_for_directory()` and UUID session IDs, are already safe. A value derived elsewhere has to be unable to contain `:`, since a collision would mix data across keys.

**Redis Cluster needs hash tags.** All keys with the same `{project_key}:{session_id}` prefix should land in one slot. Wrapping them in `{...}` hash tags achieves this when Cluster is in use.

**Postgres assumes available connections.** Give the `asyncpg` pool a size equal to or greater than the expected count of concurrent sessions. Keep it separate from any pool used by request-handler code that holds connections. More sessions also mean more rows, and the table has no bound, so the design includes a retention job (`DELETE WHERE mtime < ...`).

**Postgres does not preserve key order.** The `jsonb` type reorders keys within an entry. This is contract-safe, but tests and tooling should not byte-compare stored entries.